`tool_use_id` in a Claude Managed Agents `user.tool_confirmation` event identifies the tool call being allowed or denied. Its value is the `id` of the tool-use event, which typically looks like `sevt_...`. A `toolu_...` ID is not the right value, despite the field's name. A TypeScript example, where `event` is the tool-use event read from the stream:

```ts
await client.beta.sessions.events.send(session.id, {
  events: [{ type: 'user.tool_confirmation', tool_use_id: event.id, result: 'allow' }],
})
```